**Separate migration role: does the platform make a difference?**

*Question:* Our DBA gave migrations their own database role. We run self-hosted Claude Managed Agents on Docker Compose now and may move to Kubernetes. Is the standard upgrade enough on either?

*Answer:* On neither. A separate database role for migrations requires the additional steps for customized deployments on both Kubernetes and Docker Compose. The other triggers depend on the platform:

- **Kubernetes:** the egress gateway, your own sandbox image, or the Files API.
- **Docker Compose:** agent identity.

Follow the customized-deployment steps in Anthropic's upgrade guide as part of preparing the new release, which happens before the maintenance window. Any one item on your platform's list is enough to require them.